**RBAC Role endpoints (Claude API, beta)**

List RBAC Roles, Get RBAC Role and List RBAC Role Permissions are three `GET` endpoints in the Claude API's beta reference, all under `/v1/organizations/rbac_roles`. List RBAC Roles lists the organization's RBAC (role-based access control) Roles. Get RBAC Role retrieves one role by ID. List RBAC Role Permissions lists the permissions that a role grants.

```http
GET /v1/organizations/rbac_roles
GET /v1/organizations/rbac_roles/{rbac_role_id}
GET /v1/organizations/rbac_roles/{rbac_role_id}/permissions
```